Leases and loans each have a pair of abstract tools in one commercial real estate connector on the Claude marketplace. For loans, the pair is `loan_show_abstract` and `loan_validate_abstract`. For leases, it is `lease_show_abstract` and `lease_validate_abstract`, and a third lease tool, `lease_save_template`, is listed with them. These five tool names come from the listing for CREparser Deal Review.